Before rolling out shared browsing to her team, a support manager at an online store wants a plain answer to a question her agents keep asking: which things on a customer's page will they be unable to see? The customer support co-browsing guide in the partner-built Zoom plugin (anthropics/knowledge-work-plugins) describes privacy masking, which hides sensitive customer data from the agent during a Zoom Cobrowse session. Its list of what gets masked has five entries: Social Security numbers, credit card numbers, bank account numbers, passwords, and any field with the `.pii-mask` class.

The last entry lets her developers mark fields themselves, as the guide's sample form does:

```html
<input name="ssn" class="pii-mask" placeholder="SSN">
<input name="account" class="pii-mask" placeholder="Account Number">
```

If an agent does see sensitive data, the guide's advice is to verify that `.pii-mask` is applied to those fields.